Your organization type decides whether certain Admin API features are within reach. On Claude Console (Claude Platform) the following are unavailable, and on Claude Enterprise (claude.ai) they are available: spend limits, plugins, project tags (beta) and Claude Tag (beta). One further Enterprise-only area depends on a second condition, since it is withheld when HIPAA readiness is enabled for the organization: Claude Academy enrollments.